**I keep my whole schedule in BusyCal on my Mac and I'm fairly new to Claude plugins. What would the BusyCal plugin let me ask Claude to do day to day?**

The BusyCal plugin for Claude covers four kinds of work. You can search your events and tasks, check your availability, find free time, and create or update calendar items. All of it happens through BusyCal on your Mac. In practice, you could ask Claude to look up an event you half remember, see whether you are free on a given afternoon, find an open slot, or add a new task.